**Whether a review case is open, and why it closed**

A client of the Claude platform's beta Compliance API may ask two things about a review case from Anthropic: what state is it in, and, if it has ended, for what reason? The reason for closing is given by the `BetaComplianceReviewCaseCloseReason` object. The state is either `BetaComplianceReviewCaseOpen` or `BetaComplianceReviewCaseClosed`, and these two types together make up `BetaComplianceReviewCaseStatus`.